**Q: My understanding is that the On-Call Kit tracks whether people have started accepting Claude's diagnoses without checking them. Is that correct?**

Correct, and the measure is called the rubber-stamp fraction. The `handoff` skill in Anthropic's On-Call Kit defines it as the share of diagnoses that were acted on with no recorded verification step. In the kit, Claude investigates an alert and posts a first-pass diagnosis while a human decides what to do, and the skill treats this fraction as the early warning that humans have stopped cross-examining those diagnoses.

The figure appears every week in the "On-call health" part of the handoff message, alongside incident counts, page counts and false pages.